**Avoiding a laundry list in a findings doc**

To get observations that are actually grouped and not merely listed, state a range in your Claude Cowork synthesis prompt, for example "5-7 themes." If the evidence should stay in the words participants used, ask for verbatim quotes attributed to participant ID. And when the team needs direction for its next round of study, have the doc end with the open questions still to be answered. These three requests belong together in a prompt for synthesizing interview transcripts.